Copying values from an earlier install into a new Argo CD Application for a Claude Enterprise MCP tunnel can bring along a flag that must be `false` for the initial sync. If you chose "Your own CA", that same flag is turned to `true` once the initial sync is done, followed by one more sync. Otherwise, subsequent setup runs can leave running pods holding a certificate the tunnel doesn't trust. The flag is `setup.skip`, kept with your other values under `helm.valuesObject` in the `source` block.